**Channel instructions are an admin setting, so the outside partners in our Slack channel never see them. Correct?**

Don't count on that. With Claude Tag's **How should Claude work in channels with guests** setting on **Channel only**, Claude keeps following the channel's own instructions while a Slack guest is present, along with the instructions in any bundle attached directly to the channel. It applies them in replies that guests can read and respond to.

For that reason, treat both sets of instructions as visible to everyone in the channel, guests included. Instructions set on the workspace or the organization are a different case, because Claude doesn't have them while a guest is present. **Channel only** takes effect where the **New** Claude Tag version answers.